**Does my Skill get its own separate space in Claude's context?**

*I assumed each Agent Skill had a dedicated token allowance, so I could write as much as I liked without affecting anything else. True?*

No, there is one context window, and your Agent Skill shares it with everything else Claude needs. Four other things occupy that same space:

- the system prompt
- the conversation history
- the metadata of other Skills, meaning their names and descriptions
- the user's actual request

The recommended mindset is to treat the context window as a public good. Whatever your Skill loads sits in a space that those other items also depend on, so write the Skill's instructions as one tenant among several and keep them concise.